Two Owners of Claude Enterprise organizations compared notes. One had enabled HIPAA for the first time on December 10, 2026, and her staff's phone apps were blocked although she had never blocked them. The other, who enabled HIPAA in November 2026, saw no such block.

The difference comes from the default of the Mobile app restriction setting. It is No restriction, except that organizations enabling HIPAA for the first time starting December 2, 2026 begin with Block all mobile apps, which also covers detectable mobile browsers. Organizations that enabled HIPAA before that date start with No restriction, and applying the HIPAA configuration later doesn't change the setting.

Owners, Primary Owners, and users in custom roles with Owner access can change it under Organization settings > Capabilities > Claude mobile apps. Doing so doesn't change which features the organization's BAA covers.